**When a federation issuer was created, updated or archived, and by whom**

Creation, update and archiving each have a time and an actor ID on the federation issuer in the Claude API's example listing. Creation uses `created_at` with `created_by_actor_id`, updating uses `updated_at` with `updated_by_actor_id`, and archiving uses `archived_at` with `archived_by_actor_id`. The listing in question is the example response of List Federation Issuers (`GET /v1/organizations/federation_issuers`), an endpoint that returns archived issuers only when `include_archived=true` is passed.